How an investigation memo is structured in detail, how credibility is assessed and what rules govern updates are all kept in one place in Anthropic's Employment Counsel plugin (`employment-legal`): the `internal-investigation` reference skill. Claude is told to have it loaded ahead of any substantive work and to run Mode 4 (Draft or update memo). The skill that gives this direction is `/employment-legal:investigation-memo`.